**Q: Am I right that failed and skipped variants are supposed to stay in the manifest? A colleague wanted to strip them out to tidy it up before the trade study.**

You're right. The design-space-explore skill in Anthropic's Claude for Manufacturing plugin tells Claude never to drop a failed or skipped row from the variant manifest, which keeps one row per CAD variant, generated or not. A manifest that lists only what worked describes a design space narrower than the one actually explored. The `trade-study-report` skill, which scores variants from the manifest, would then score against that narrower picture without knowing it was incomplete. Rows marked `regeneration_failed` or `skipped` therefore belong in the file alongside the `generated` ones.